A Business Associate Agreement (BAA) with Anthropic might cover protected health information (PHI) only when you use zero data retention (ZDR). If yours does, don't send PHI through a Claude workspace that has 30-day retention. To use PHI with a model that requires 30-day retention, ask your Anthropic account team about a separate HIPAA-ready organization. Send no PHI until they confirm that the organization is ready.